A licensing manager is comparing how long several competing drugs stay protected, and he wants every patent in the write-up to be easy for non-lawyers on his team to open. His counsel may later ask for the official wording.

The asset-comps writing style guide in Anthropic's anthropics/life-sciences repository covers both needs. It tells Claude to link patents through Google Patents, and the reason it gives is accessibility. The link ends in the patent's publication number:

```
https://patents.google.com/patent/<publication number>
```

The alternative is a USPTO link, used if the official text is needed. So the team's everyday reading goes through Google Patents, while a point that depends on the official text can be linked to the USPTO.